A `disabled` Access Transparency status reported by an update to Compliance Settings in the Claude API may not be accurate. When the status can't be read, the update is saved anyway and reports `disabled` regardless of what is really set. A retrieval under the same condition fails with an error. The way to confirm the real status is to fetch the settings once more with `GET /v1/organizations/compliance_settings` and the `anthropic-beta: efs-2026-10-01` header, then read the beta `access_transparency` field.